Players of an online game abandon the in-game help chat before it answers. The bot runs on Claude Opus 5.6, looks up help articles for each question and calls a tool to check account status. The developer is about to swap models straight away.

There is an earlier step: lower the effort level and see whether replies become fast enough. If they are still too slow because of retrieval-augmented generation (RAG, meaning fetching relevant content into Claude's context), tool use or long prompts, then try Claude Haiku 5.5. This bot uses both retrieval and a tool, so it may well reach that second step. Claude Haiku 5.5 is fastest at `low` effort, a setting that suits chat and short tool tasks such as the account check. Speed remains one side of a trade-off with cost and accuracy.